An HTTP 400 `invalid_request_error` on `tool_choice` comes from the Claude API when `tool_choice` names a tool whose `allowed_callers` list lacks `"direct"`. The `allowed_callers` field states who may invoke a tool, and a code execution version there enables programmatic tool calling (`code_execution_20260120` or later), meaning calls from Claude's code. There are two fixes. You can remove the tool from `tool_choice` and let Claude call it from code, or you can add `"direct"` to the list:

```json
{
  "allowed_callers": ["direct", "code_execution_20260120"]
}
```